**Q: Does Google Cloud let Claude Opus 5.5 keep using `computer_20251124`? We'd love to postpone the rewrite.**

It doesn't. For Claude Opus 5.5, both Google Cloud and the Claude API accept only the computer toolset (`computer_toolset_20260801`), and a request with `computer_20251124` gets a 400. Amazon Bedrock is the platform that still accepts the earlier tool for this model.

The rewrite covers the request, which becomes a single `{"type": "computer_toolset_20260801"}` entry with no beta header, and the agent loop that executes Claude's desktop actions. You can make and test those changes on Claude Opus 5, which accepts both forms (one per request), and move to Claude Opus 5.5 once the toolset version works.